**Questions new contributors ask about anthropic-sdk-python style**

The answers come from the CLAUDE.md guide in the repository of Anthropic's Python SDK.

**My helper is private. Why shouldn't it start with an underscore?**
Check the file name. If the name itself starts with `_`, the file is already marked private, and no function, class or constant in it gets the prefix. The extra underscore adds nothing. It also makes pyright's `reportUnusedFunction` fire on helpers that are used from other modules.

**Does that mean TypeVars in such a file lose their underscore?**
No. TypeVars always keep the `_T` spelling.

**Can I put setup logic in a `resolve_*()` function and call it before building the object?**
Not if that logic only ever builds one object. It belongs in the object's `__init__`, because the aim is less indirection. The exception is when something rebuilds instances elsewhere.

**How closely should my helper follow the other SDKs?**
Try to match the TypeScript and Go SDKs in five areas: helper and option names, defaults, telemetry tags, model-visible strings, and environment variables.

**What if the matching design is awkward in Python?**
Python idiom wins when it conflicts with parity. The guide's example is choosing a context manager over a `close` hook. Say in the pull request that you made that choice.

**Should a comment record that my code mirrors another SDK?**
No. Notes such as "matches the Go SDK" stay out of code comments.